# Review checklist for a Claude for Manufacturing report page

This checklist applies the house rules in `shared/artifact-style.md` of the Claude for Manufacturing plugin to a finished HTML artifact, such as a data quality report or a morning production report. The style treats these pages as operating tools for a plant.

**Evidence on the page**

- Anything built from an export carries the freshness banner. This panel opens the page before the numbers and lists each data source, when it last refreshed and the window it covers. Skills are told never to skip it.
- No count stands without an example row. A count says that a problem exists, and a real row shows what the problem is.
- A proposed correction that awaits approval is complete. Its proposal block tells the reader what was found, what the fix would do, the number of records affected, and what those records would become.

**Appearance**

- The colors come from the shared palette, since inventing a new one per skill is on the "what not to do" list.
- The page has no hero, no illustration and no marketing copy.

**Handover**

- The page goes out once. A skill publishes the artifact and never supplies the same content again as a downloadable `.html` file.
- Any file next to the artifact is a genuinely different deliverable that the skill already promises, for instance the XLSX dataset or the pulse's short Operations page.